Reading members' Claude Academy enrollments through the Claude API takes a specific credential: an Admin API key that has the `read:academy` scope. A curl request presents that key as a bearer token, using the option `-H "Authorization: Bearer $ANTHROPIC_API_KEY"`, where the environment variable contains the key. This is how a call to the beta List Academy Enrollments endpoint, `GET /v1/organizations/academy/enrollments`, authenticates. The organization also has to be a Claude Enterprise organization. Those with HIPAA readiness enabled have no access, and Claude Platform (Claude Console) organizations have none either.